**Quick check before I apply Golden Hour from the theme-factory skill: beige goes behind, brown goes on the text. Correct?**

Yes. The Golden Hour theme in the theme-factory skill of Anthropic's anthropics/skills repository assigns Warm Beige, `#d4b896`, to neutral backgrounds and Chocolate Brown, `#4a403a`, to dark text and anchors. The theme file, `skills/theme-factory/themes/golden-hour.md`, lists the two entries this way:

```
- **Warm Beige**: `#d4b896` - Neutral backgrounds
- **Chocolate Brown**: `#4a403a` - Dark text and anchors
```

Accent work in Golden Hour goes to the other half of the four-color palette. Mustard Yellow (`#f4a900`) is the bold primary accent, and Terracotta (`#c1666b`) is the warm secondary color.